# A research task with fetching, code and thinking, run in bulk

Imagine hundreds of Claude requests that each fetch a web page, execute code and use extended thinking under a system message. All of that can run asynchronously in a batch. So can web search, MCP connectors, advisor, tool search, vision and multi-turn conversations. A request that depends on Async tools cannot, because those are the tool-use feature left out of the Message Batches API, which otherwise supports every server tool.